**Splitting a question into terms before a lexical search**

The query "a INC-2023-Q4-011" turns into a list of two terms, ["a", "INC-2023-Q4-011"], before any documents are scored, and the incident ID stays intact as a single term. Breaking a user's question apart this way is called tokenizing the query. It is the first of four steps in BM25 (Best Match 25), the algorithm that Claude Academy's "Building with the Claude API" course uses for exact-term search in RAG (retrieval-augmented generation) pipelines.